**`PreToolUse` hooks as guardrails in Claude Code**

A hook on the `PreToolUse` lifecycle event can block an action in Claude Code, for example an edit to `.env`. That block is enforcement. Writing "never edit `.env`" in CLAUDE.md (the persistent context loaded every session) or in a skill is only a request to Claude, and it carries no guarantee. If a rule has to hold every time, implement it as a hook rather than as a prompt instruction.